On the whiteboard of a farm-sensor startup are four chores for its crop-report agent: pick up jobs, keep signaling that a job is alive, measure the backlog, and halt a run. The lead developer has assigned herself all four as hand-written HTTP calls in one program.

With self-hosted environments in Claude Managed Agents (beta, header `managed-agents-2026-04-01`), the chores split in two. The worker helpers handle the claim and keep-alive loop, so she doesn't call those endpoints directly. The other two belong in separate monitoring or operations tooling, authenticated with the organization API key and run outside the worker host:

- Queue statistics: `GET /v1/environments/{environment_id}/work/stats`
- Stopping a session: `POST /v1/environments/{environment_id}/work/{work_id}/stop`

Claude Models on Google Cloud (Anthropic managed) is different: there you write your own worker, which calls the Environments Work endpoints.